Memory stores in Claude Managed Agents (beta) give an agent information that survives from one session to the next. By default, every Managed Agents session begins with a fresh context, and whatever state the agent accumulated disappears when that session ends. A memory store is where the agent can keep things worth carrying forward: user preferences, project conventions, mistakes it made earlier, and context about the domain it works in.